**Briefing: The sysVI Reference in the Bio-Research Plugin**

**What it is.** `batch_correction_sysvi.md` is a reference file belonging to the scvi-tools skill of the bio-research plugin, which Anthropic publishes in the anthropics/knowledge-work-plugins repository on GitHub. Its subject is system-level batch correction with sysVI (System Variational Inference), which is built for joining data that differ in major ways by technology or by study.

**Where it recommends sysVI.** Three scenarios receive that recommendation: atlas-scale integration, integration across studies, and combining 10x data with Smart-seq2 data.

**How the work is organized.** The basic workflow begins with data preparation, moves to choosing highly variable genes (HVGs), continues with model setup and training, and ends with extracting representations.

**A setting that reflects cross-system work.** Gene selection keeps 4,000 genes, since integrating across systems calls for a larger set, and it takes the system into account through `batch_key`:

```python
sc.pp.highly_variable_genes(
    adata,
    n_top_genes=4000,
    flavor="seurat_v3",
    batch_key="system",
    layer="counts"
)
```

Checking that those genes are expressed in both systems is an optional step before the data are subset.

**A fallback it describes.** Harmony can be combined with scVI. The sequence is `sc.pp.pca(adata)` followed by `sce.pp.harmony_integrate(adata, key="system")`, where `sce` is `scanpy.external`. The analyst then has two choices: work directly with the Harmony representation, or train scVI on the embedding that Harmony corrected.